**Allowed models** is the setting on a self-managed seat tier in Claude for government that controls which Claude models users on the tier may use. A self-managed tier is one that the organization creates itself. Leaving the setting empty gives those users no model access. Claude Desktop's model picker leaves out models marked **Deprecated**, so allow at least one model that doesn't carry that mark.